Changing the version of the Zoom Rooms app is a device-level call in the Zoom Rooms API. The request uses the `PUT` method, and its path holds a room ID and a device ID before ending in `app_version`:

```
PUT /rooms/{roomId}/devices/{deviceId}/app_version
```

That path sits under the base URL `https://api.zoom.us/v2`. The `rooms.md` inventory in the Zoom plugin for Claude gives the operation ID as `changeZoomRoomsAppVersion`.